A prospective buyer reading a first-round sell-side M&A letter first meets the opportunity and the seller's objectives (Introduction), then the timeline, key dates and expected number of rounds (Process Overview). Next come the IOI Requirements for the indication of interest, followed by the destination, deadline date and time, and format (Submission Details). A reference to the NDA, or non-disclosure agreement, and data room access forms the Confidentiality Reminder, and banker contacts for questions close the letter (Contact Information). This six-section structure for initial process letters and IOI instructions comes from process-letter, a skill in the Investment Banking plugin of Anthropic's anthropics/financial-services repository.